Halfway through a Claude Code session, Tomás finds that a small formatting cleanup has exposed a tangled bug in his booking app. He assumes that getting a model suited to harder work means quitting and starting over. That isn't necessary, because Claude Code runs on the same models as the Claude app and lets him switch between them mid-session. He types:

```
/model
```

Then he picks the model that matches the work. Sonnet is the recommended default for everyday features, bug fixes, tests, and reviews. Opus suits complex debugging, large refactors, and high-stakes changes, so it fits his tangled bug. Haiku suits quick questions, formatting, and mechanical edits. Once the bug is fixed, he can type `/model` again and go back to Sonnet.